A JSON Schema describing a tool's parameters can be turned into a grammar by the Claude API so that Claude's tool inputs follow it. The API has no separate compiler for this job and reuses the pipeline behind structured outputs, its feature for validated JSON responses. The schema it compiles is the tool's `input_schema`, and the step happens for tools that set `strict: true`, which is strict tool use.